Two engineers at a theater's seat-booking service disagree. One says their Claude Opus 4.6 coding assistant is accurate enough that no instruction about guessing is needed. The other wants every statement about the reservation code to rest on something the assistant actually read.

Both have a point. Claude's latest models are less prone to hallucinations and already give more accurate answers grounded in the code. Anthropic's `<investigate_before_answering>` sample prompt exists to push that behavior further. Its closing sentence, shown here inside the tags, sets the rule:

```text
<investigate_before_answering>
Never make any claims about code before investigating unless you are certain of the
correct answer - give grounded and hallucination-free answers.
</investigate_before_answering>
```

There is one exception: Claude may answer without investigating only when it is certain. The full sample also requires reading any file that the user references.